**Q: Checking two things about customer-inquiry-intake in Claude for Manufacturing: a customer going silent won't kill the inquiry, and the skill doesn't do any costing. Both right?**

Both are right. When the customer doesn't reply, the skill has Claude surface the inquiry as stale. Stale status never cancels, declines or closes it.

On scope, the skill's work stops at three things: the registers (its records of what the customer never stated and what was stated two different ways), the questions back to the customer, and the bid/no-bid recommendation. Machine hours, cycle times and costing belong to a different skill, `quote-build`.